A nonprofit's only developer sends several group descriptions to a model at once. He has two questions: which answer belongs to which group, and will he also receive one combined summary for the board?

The parallelization example in the Claude Cookbook notebook "Basic workflows" (December 19, 2024, Python) settles both. Its helper `parallel()` runs one prompt over a list of inputs concurrently and returns one separate analysis per input, in the order of the input list. It submits one job per input into a list called `futures`, then collects the results in that same sequence:

```python
return [f.result() for f in futures]
```

In the example, the results arrive as Customers, Employees, Investors, Suppliers, so position identifies the group. The example prints the analyses one after another and has no step that merges or synthesizes them, so he must add the board summary himself. The notebook's code is a sample, not production code.